A branch that tests whether an object is a typed Claude API message can stop running after an upgrade to API version `2026-10-21`, because the test evaluates to false. In Ruby SDK v2, rewriting it as `messages.grep(Anthropic::MessageParam)` or as `when Anthropic::MessageParam` restores the match. The checks that now come back false are `message.is_a?(Anthropic::MessageParam)` in Ruby and `instanceof MessageParam` in the PHP SDK.